**I assume Zoom can notify my server when a transcript is done. Is that so, and which events matter?**

Yes, through webhooks. The Zoom plugin's AI Companion Integration guide, in Anthropic's knowledge-work-plugins repository, listens for three events. `recording.transcript_completed` means the transcript is ready. `recording.completed` means recording processing has finished and may include a summary. `meeting.ended` signals that the summary will be generated soon. The example handler takes the meeting UUID from `payload.object.uuid` and answers with status 200:

```javascript
app.post('/webhook', (req, res) => {
  const { event, payload } = req.body;
  
  switch (event) {
    case 'recording.transcript_completed':
      console.log('Transcript ready for meeting:', payload.object.uuid);
      fetchAndStoreTranscript(payload.object.uuid);
      break;
      
    case 'recording.completed':
      console.log('Recording ready:', payload.object.uuid);
      break;
      
    case 'meeting.ended':
      console.log('Meeting ended:', payload.object.uuid);
      break;
  }
  
  res.sendStatus(200);
});
```